Priya has just joined a small software team and has been asked to connect their internal tool to Zoom's team chat. Before she writes any code, she wants one place that shows which permissions exist for chat and what each one opens up.

The Zoom plugin in Anthropic's knowledge-work-plugins GitHub repository includes such a list. It is the file `skills/oauth/references/classic-scopes.md`, which draws on `developers.zoom.us/docs/integrations/oauth-scopes/`. It catalogs Zoom's classic OAuth scopes, the named permissions an app requests, and gives each one a short description and its associated APIs.

Priya goes to the Chat category. It includes the scope families `chat`, `chat_channel`, `chat_contact` and `chat_event`, with entries such as `chat:read`, `chat_channel:write:admin` and `chat_event:write`. She matches the calls she plans to make against the API lists under each entry.